The connector's owner directs the task when Claude Tag uses that person's personal connectors in a Slack channel. Claude is designed to take its direction from the owner and to treat what other people post in the thread as information for the task rather than as instructions. If the owner wants the work to end, they can tell Claude to stop in the task's thread.